# How to limit which hosts sandboxed Bash commands can reach

These steps use `SandboxNetworkConfig`, the `network` field of the `sandbox` option in the TypeScript Agent SDK's `query()`.

1. **Enable the sandbox.** Network settings apply to sandboxed Bash commands when the parent `SandboxSettings` has `enabled: true`. The WebFetch tool is not restricted by them and follows permission rules instead.

2. **List the hosts to allow.** Domains in `allowedDomains` are reachable by sandboxed processes without approval. The list is empty by default.

3. **List the hosts to block.** Sandboxed processes cannot access domains in `deniedDomains`, which also starts empty. A denied entry takes precedence over an allowed one.

```typescript
sandbox: {
  enabled: true,
  network: {
    allowedDomains: ["registry.example.com"],
    deniedDomains: ["uploads.example.com"]
  }
}
```

4. **Decide what happens with unlisted hosts.** To deny hosts outside the network allowlist instead of prompting, turn on `strictAllowlist`. It defaults to `false` and needs Claude Code v2.1.219 or later. Place it in user settings, managed settings or CLI `--settings` settings, because a value in project settings is ignored. In-process tools such as WebFetch are not gated by it.

5. **Set proxy ports if you need them.** `httpProxyPort` is the HTTP proxy port for network requests, and `socksProxyPort` is the SOCKS proxy port. Both are numbers and are `undefined` by default.

One limitation affects step 2. The built-in sandbox proxy enforces `allowedDomains` from the requested hostname, and by default it neither terminates nor inspects TLS traffic. Techniques such as domain fronting can therefore potentially bypass the allowed list.